**Q: So what did Adam Ward actually get out of automating his sales updates? Just his Sundays back?**

Time was part of it. In his August 24, 2026 article, Ward, a field marketer on Anthropic's marketing team, said Claude automated a manual process that used to take him hours every Sunday, when he collated updates into slides for a Monday stand-up. He considers the larger gain to be something else, though. In his words, he and his team "gained something much better than time: our output is now more personal, more useful, and more measurable." The project was a weekly personalized digest for sales reps built with Claude Code.